A manufacturer's longest-serving engineer can't reach the server for its quality-inspection agents, while newer colleagues sign in without trouble. Over the years he has been added to a great many directory groups, including the right one.

Microsoft Entra ID leaves the `groups` claim out of a token when the person belongs to many groups. A self-hosted Claude Managed Agents server with single sign-on assigns roles from the token's groups, so he matches no `roles` entry. That case produces a `403` and the log text `token holds no role`.

There are two ways to prevent it. One is to have Entra ID emit only the groups assigned to the application. The other is to assign app roles to people in Entra ID and add this to the issuer entry under `auth.issuers` in the settings file:

```yaml
groups_claim: roles
```

The server then reads app roles in place of groups.